**`claude-code.d.ts`, the type declarations for Claude Code mods**

`mods/types/claude-code.d.ts` in the `anthropics/claude-code` GitHub repository documents the events, mods API methods, and props available to a mod, which is a Claude Code plugin with a hooks module as its entry point. Each entry has a comment above it that says what the event, method, or prop does. The GitHub copy can describe a newer or older Claude Code version than the one installed. For declarations that match the installed version, search the copy that Claude Code writes into the mod's directory.